**Running and paused runs affect the session differently**

Whether an open dynamic workflow run keeps its Claude Managed Agents (beta) session busy depends on the run's state. As long as the run is running, the session status remains `running`; the only idle possible then carries `requires_action` and means that nothing is working while a thread waits for the client. Once the run is paused, nothing about it stops the session from going idle, so a client that exits on idle may quit with the run unfinished. The event involved in both cases is `session.status_idle`.